**Q: Our settings file has no `pricing` block at all. I take it self-hosted Claude Managed Agents then fetches today's Anthropic prices live?**

Not quite. With no `pricing.models` entries, the server falls back to Anthropic's list prices as they stood at your server's release, so the defaults are tied to the release that you run. To use other numbers, add entries to `pricing.models` in the YAML settings file. The key of each entry is a model ID, and its `input` and `output` values are quoted prices in US dollars per million tokens. You don't have to list the whole catalog: a model with no entry stays on its default price. The server uses these figures to work out a session's cost for session budgets.